**I want old tool results gone without summarizing the whole chat. Which feature is that?**

*My agent already uses Claude's memory tool, and the conversations run long.*

That describes context editing. It clears specific tool results on the client, and it pairs with the memory tool to manage long-running conversations.

The feature you are trying to avoid here is compaction, which works differently in both scope and location. Compaction covers the whole conversation, runs on the server, and triggers automatically when the conversation approaches the context window limit. It pairs with the memory tool as well.

So for targeted removal of particular tool results, pick context editing. For an automatic server-side summary near the limit, pick compaction.